When the work item's state must change now, and the worker's confirmation can't be awaited, self-hosted Claude Managed Agents (beta) lets a stop request mark it `stopped` at once. In-flight tool calls are not ended sooner, because the worker finds out on its next heartbeat. Go callers set `BetaSelfHostedWorkStopRequest: anthropic.BetaSelfHostedWorkStopRequestParam{Force: anthropic.Bool(true)}`. Java and Rust callers chain `.force(true)`, C# sets `Force = true`, the CLI takes `--force`, and Python passes `force=True`.